A range added to an organization's IP allowlist is not necessarily in force: it goes unenforced if the range is inactive or the allowlist itself is switched off. The Compliance API (`GET /v1/compliance/activities`) therefore needs careful reading. The added range, such as "192.0.2.0/24", is in `ip_range`, and `ip_range_active` shows whether it was added as active (true) or saved inactive (false). Older activities that predate the two fields lack both. These optional fields belong to `org_ip_restriction_created`.